**If I switch on OTLP log export for self-hosted Claude Managed Agents, does standard error go quiet? And what's the switch called?**

The switch is the environment variable `OTEL_LOGS_EXPORTER`, and the value to give it is `otlp`:

```bash
OTEL_LOGS_EXPORTER=otlp
```

Standard error keeps receiving the log. The setting adds a second destination: the server also sends its log lines to your OpenTelemetry collector, while Docker, Kubernetes, or your service manager continues to collect from standard error.

One warning applies before you enable it. The log lines can identify people, so that information reaches the collector too. The server keeps no log files itself, which means your log pipeline and your collector determine how long the lines are kept.